A finance controller notices that one enthusiastic analyst drives most of the Claude usage in the company's Slack channels. He asks the Owner to give that person a monthly ceiling.

Claude Tag has no such control. Spend limits apply at the organization level and the channel level, and there's no way to cap what one member can spend in channels. The closest available step is a limit on the channels where the analyst does heavy work, which applies to the channel and not to the analyst alone.

Direct messages follow a different rule. One-to-one DM usage from a member who has connected a Claude account bills to that member's own seat and follows the seat's usual limits. A DM from a member who hasn't connected an account can bill to the organization, and work in a group DM bills to the organization.